A Zoom Video SDK for Windows build that does not link the SDK library fails with this linker message:

```
error LNK2019: unresolved external symbol "CreateZoomVideoSDKObj"
```

The library that has to be linked is `sdk.lib`. In the expected project structure described by the build errors guide of the partner-built Zoom plugin (GitHub repository anthropics/knowledge-work-plugins), that file is stored in the libraries subfolder, `SDK/lib/`.